The quick start path of the law-student plugin's `cold-start-interview` skill (anthropics/claude-for-legal) has Claude ask only the basics: who the user is, what they are studying, and the bar jurisdiction if applicable. Every other field in the config is written with a `[DEFAULT]` marker. Claude closes by telling the student that sensible defaults were used for case-brief format, flashcard style and outlining conventions, and that when a skill's output feels off, the cause is usually a default the student should tune.